**Can text that a subagent reads be used to inject instructions in Claude Code?**

*I delegate a lot of reading to subagents. If one of them opens content with planted instructions, has Claude Code done anything about that route?*

It has. What you describe is indirect prompt injection, where instructions arrive inside content that a model reads and not from the user. Claude Code 2.1.210 (July 14, 2026) hardened the Agent tool against indirect prompt injection via content that a subagent read. The release note described this as hardening, and it did not claim that the attack had become impossible. To get the change, run `claude --version` and make sure that you are on 2.1.210 or a later release.